An onboarding checklist at a furniture retailer ends with "complete the Claude Console wizard, done." The developer of its assembly-instructions helper, an Azure Functions app with a managed identity, follows it exactly, and the first token exchange fails.

The checklist needs one more line. In Workload Identity Federation, the **Microsoft Entra** tile of the **Connect workload** wizard creates the federation issuer (the record for the Entra tenant) with `max_jwt_lifetime_seconds` set to `7500`, and it shows no field for changing that during creation. Azure managed identity tokens can span up to 24 hours, so these workloads need `86400`.

After completing the wizard, open the **Issuers** tab on the Workload identity page (`platform.claude.com/keys/workload-identity`), edit the issuer, and raise the value to `86400`. Updating the issuer through the Admin API works too. The team should note the trade-off beside that step: a leaked Entra token then stays exchangeable for longer, and a leak calls for disabling the federation rule.